**Showing progress on a bulk job**

Ingrid manages a customer-support archive, and her team keeps asking how far along the bulk Claude job is and whether any items failed. So far she has answered "still running," which satisfies nobody.

The response of the Claude API's Retrieve a Message Batch endpoint (`GET /v1/messages/batches/{message_batch_id}`) includes a `request_counts` object with a number under each of five keys: `canceled`, `errored`, `expired`, `processing` and `succeeded`. For example:

```json
"request_counts": {
  "canceled": 10,
  "errored": 30,
  "expired": 10,
  "processing": 100,
  "succeeded": 50
}
```

With those values Ingrid could report 50 succeeded, 30 errored, 10 canceled, 10 expired and 100 still processing. The endpoint is idempotent, so she can call it again later for fresh counts.